Starting from an empty folder, a junior developer asks Claude Code to create his first `main.tf`. A tip about the company's Terraform plugin appears below the spinner, and he is puzzled, because the plugin's entry in `marketplace.json` has this signal and there was no file to read:

```json
"signals": { "filesRead": ["**/*.tf"] }
```

The match is expected. Two plugin relevance signals reach further than files Claude has read: `filesRead`, which holds glob patterns for file paths, and `manifestDeps`, which looks for dependencies in package manifests. Both also match against files Claude has written or edited this session, and against the project's auto-loaded `CLAUDE.md` memory files.

The newly written `main.tf` therefore satisfied the pattern. For marketplace operators, this means one pattern covers reading, writing and editing, and a broad pattern that fits a `CLAUDE.md` path can match through an auto-loaded memory file.